`schema_enforcement_failed` as a turn's `stop_reason` says that the output never matched the schema. A streaming loop over the beta tool runner in the Claude TypeScript SDK raises it as an error, regardless of whether the turn includes a tool call, and the surrounding `catch` rethrows that error instead of retrying. The comparison casts `stop_reason` to `string`.

```typescript
class TruncatedToolInput extends Error {} // rethrown by the catch block

if ((message.stop_reason as string) === "schema_enforcement_failed") {
  throw new TruncatedToolInput("output never matched the schema");
}
```